Two goals can seem to conflict in a long Claude API chat: keeping the cached prefix (the opening part of the request that prompt caching matches on) intact, and giving Claude a fresh instruction with operator authority. Rewriting the top-level `system` prompt changes the prefix. Appending the instruction to `messages` under `role: "system"` meets both goals, since the original prompt stays as it was. The feature is called a mid-conversation system message. It is model-gated, and sending one to an unsupported model produces a 400 with the text `role 'system' is not supported on this model`.